**`reconnect_max_attempts` and `reconnect_base_delay_ms`**

`reconnect_max_attempts` and `reconnect_base_delay_ms` govern mid-stream reconnection after a network failure in the RTMS bot example of the Zoom plugin, a partner-built Claude plugin in anthropics/knowledge-work-plugins. RTMS stands for Real-Time Media Streams. `reconnect_max_attempts` defaults to 3; the example says to increase it for critical meetings or an unstable network and to decrease it for cost-sensitive batch processing. `reconnect_base_delay_ms` defaults to 2000 (2s) and is the initial delay of an exponential backoff. It should be increased for international connections and decreased on a local network.

```javascript
reconnect_max_attempts: 3,
reconnect_base_delay_ms: 2000,
// Exponential backoff: 2s, 4s, 8s...
```